Someone writing an eval runner for a Claude app has to decide what to save as each case completes. The `/claude-api build-eval` workflow settles it: save an identifier and the complete input text, ordered labels, why the response stopped, whether it was clipped, the score, the model that answered, and the side-channel measurements selected for this eval. Those become `prompt_id`, `prompt`, `tags`, `stop_reason`, `status`, `grade` and `model`, plus the metric keys, all inside one JSON object that forms a row of `results.jsonl`.